The Assignee tag of the Zoom Tasks API groups three operations on a task's assignees. GET on `/tasks/items/{taskId}/assignees` gets the assignees, POST on the same path adds assignees, and DELETE with a `{userId}` appended removes one assignee from the task. The partner-built Zoom plugin in Anthropic's knowledge-work-plugins repository gives their OpenAPI operation IDs as follows:

```
GET    /tasks/items/{taskId}/assignees            GetAssigneesOfATask
POST   /tasks/items/{taskId}/assignees            addTasksAssignees
DELETE /tasks/items/{taskId}/assignees/{userId}   removeTaskAssignee
```